A gateway can reject just one piece of what a self-hosted Claude Managed Agents server sends, and that can be enough for all turns to fail. The remedy is to have the gateway meet the model gateway requirements. To learn whether this is happening, confirm that the address and credential for the gateway are right, then look for a partial refusal in the log that the model gateway itself keeps.